# Streaming Responses in the Anthropic Go SDK

Streaming delivers a Claude API response as a sequence of events. In the Anthropic Go SDK, the entry point is `client.Messages.NewStreaming`, which takes a context and an `anthropic.MessageNewParams` struct and returns a stream object.

Three methods drive the stream. `stream.Next()` is the loop condition that advances to the next event, `stream.Current()` returns that event, and `stream.Err()` reports a failure once the loop has ended.

```go
client := anthropic.NewClient()

stream := client.Messages.NewStreaming(context.TODO(), anthropic.MessageNewParams{
	Model:     anthropic.ModelClaudeOpus5_6,
	MaxTokens: 1024,
	System: []anthropic.TextBlockParam{
		{Text: "Be very serious at all times."},
	},
	Messages: []anthropic.MessageParam{
		anthropic.NewUserMessage(anthropic.NewTextBlock("What is a quaternion?")),
	},
})

message := anthropic.Message{}
for stream.Next() {
	event := stream.Current()
	err := message.Accumulate(event)
	if err != nil {
		panic(err)
	}

	switch eventVariant := event.AsAny().(type) {
	case anthropic.ContentBlockDeltaEvent:
		switch deltaVariant := eventVariant.Delta.AsAny().(type) {
		case anthropic.TextDelta:
			print(deltaVariant.Text)
		}
	}
}

if stream.Err() != nil {
	panic(stream.Err())
}
```

The loop body does two separate jobs. The first is assembly: an empty `anthropic.Message{}` is declared before the loop, and each event is fed to `message.Accumulate(event)`, so the full message is built up piece by piece. That method returns an error, which the code tests on every pass.

The second job is display. Text fragments sit two levels deep, which explains the nested type switches. The outer switch on `event.AsAny()` selects `anthropic.ContentBlockDeltaEvent`. The inner switch on `eventVariant.Delta.AsAny()` selects `anthropic.TextDelta`, whose `Text` field holds the fragment to print.

Since the params type is the same one used for non-streaming calls, a system prompt is written the same way here: a `[]anthropic.TextBlockParam` slice assigned to the `System` field.